**Preventing a silent fallback to direct connections**

Network-layer egress rules are the safeguard for administrators who cannot accept Claude Desktop on 3P bypassing the proxy unnoticed. The risk arises when a pinned proxy auto-configuration script fails to download: app traffic goes out directly, and no proxy is passed to the Claude Code engine that acts as the agent. Put those egress rules in place alongside the managed key that pins the script, `egressProxyPacUrl`, which is supported from Claude Desktop 1.44121.1.